A lab manager at a university chemistry department has been asked to find an add-on for Claude that her graduate students could use for work on biological molecules. Before she recommends anything, she wants to know where it is listed, who built it, and whether the listing carries any mark from Anthropic.

The NVIDIA BioNeMo Agent Toolkit answers those three questions on its listing. It is a plugin in the Claude plugin marketplace on claude.com, found at https://claude.com/marketplace/plugins/nvidia-bionemo-agent-toolkit. The maker shown is NVIDIA BioNeMo, and the listing is marked "Anthropic verified". She can send her students that address and tell them the plugin comes from NVIDIA BioNeMo and carries the Anthropic verified label.